A marketing researcher has found a dataset that looks right for a campaign analysis, but she does not know who is responsible for it or whether it is approved. She would like those answers before she runs a single query.

The Informatica plugin for Claude checks four things about data in the enterprise catalog of Informatica Intelligent Data Management Cloud (IDMC): ownership, certification, sensitivity and applicable policy. It also gives safe-usage guidance grounded in catalog metadata, meaning the information that the catalog records about the data. These checks and this guidance come before any data is queried.

She can adapt a prompt from the plugin's marketplace listing: "Is the customer_email column in the billing schema classified as sensitive, and what policies apply to it?" Her organization needs an Informatica IDMC tenant and the Informatica Catalog Discovery connector.